# How to Gate a Custom Tool Behind Approval (Claude Managed Agents, Python)

Use this procedure when a Claude Managed Agents session (beta, Python SDK) emits an `agent.custom_tool_use` event whose `evaluated_permission` is `"ask"`. A custom tool runs in your code, and `ask` means the call needs a decision first. You write two helpers: `approved_by_user(name, input)` to get the decision and `call_tool(name, input)` to run the tool.

1. Open the event stream, and only afterwards send the `user.message` that starts the turn.
2. On an `ask` call, obtain the decision.
3. Send a `user.tool_confirmation` with `result` set to `"allow"` or `"deny"`. This goes out in both cases and precedes any result.
4. If approved, run the tool and send a `user.custom_tool_result`. If refused, stop there.
5. Keep reading until the session goes idle for a reason other than `requires_action`.

```python
with client.beta.sessions.events.stream(session.id) as stream:
    client.beta.sessions.events.send(
        session.id,
        events=[{"type": "user.message", "content": [{"type": "text", "text": "Run the tests."}]}],
    )
    for event in stream:
        if event.type == "agent.custom_tool_use" and event.evaluated_permission == "ask":
            approved = approved_by_user(event.name, event.input)
            client.beta.sessions.events.send(session.id, events=[{
                "type": "user.tool_confirmation",
                "tool_use_id": event.id,
                "result": "allow" if approved else "deny",
            }])
            if approved:
                client.beta.sessions.events.send(session.id, events=[{
                    "type": "user.custom_tool_result",
                    "custom_tool_use_id": event.id,
                    "content": [{"type": "text", "text": call_tool(event.name, event.input)}],
                }])
        elif event.type == "session.status_idle" and event.stop_reason.type != "requires_action":
            break
```

Both replies carry `event.id`, under different keys: `tool_use_id` for the confirmation and `custom_tool_use_id` for the result. The idle check matters in step 5 because `requires_action` signals that the session is waiting on your client, so leaving the loop then would abandon the pending call. This snippet shows only the `ask` branch; a full loop also handles `allow`.